**`Remove-Item`, `rd`, `rmdir`, `del` and `erase` in Claude Code's PowerShell tool**

`Remove-Item` and the `cmd` built-ins `rd`, `rmdir`, `del` and `erase` each get their own deletion checks in Claude Code once you enable the PowerShell tool. These checks are separate from the critical-path list, which is the list Claude Code uses to guard Bash `rm` commands. For `Remove-Item`, the result depends on the command's target. For the four `cmd` built-ins, Claude Code checks whether the target is a system path, such as a drive root, and that check needs Claude Code v2.1.283 or later.